**Allowed workspace folders** is a setting under **Sessions and access** on the **Config** page of the Claude for Government admin portal. It determines which folders members can pick as a project folder in Claude Desktop. The default is **Any folder**, so the setting places no limit on the choice until an administrator changes it. It applies to Claude Desktop, and subfolders of a listed folder are included.